# Practice problems: will this advisor request succeed?

These exercises cover the beta advisor tool on the Claude API, in which an executor model consults an advisor model for guidance during generation. A Covered Model is one that requires 30-day data retention unless the organization qualifies to use it with zero data retention (ZDR). Claude Opus 5.6 is an example.

**1. The executor is not a Covered Model, but the advisor is Claude Opus 5.6. Does the retention requirement matter?**

Yes. It also applies to a Covered Model in the advisor role. If the organization or workspace doesn't meet it, the request fails.

**2. The advisor tool is eligible for ZDR. Does that exempt Claude Opus 5.6?**

No. The tool's eligibility comes with restrictions for Covered Models. Opus 5.6 as advisor still needs 30-day retention, and the one exception is an organization that qualifies to use Covered Models with ZDR.

**3. Which model replaces `claude-opus-5-6` when the requirement can't be met, and must the executor change?**

Use Claude Opus 5.5 (`claude-opus-5-5`), which isn't a Covered Model. The executor can stay, because Opus 5.5 and Opus 5.6 advise the same executors.

**4. A developer names Claude Haiku 4.5 as both executor and advisor, reasoning that it is a supported model. What happens?**

The pair is invalid, so the API returns a `400 invalid_request_error` naming it. Haiku 4.5 is supported for the advisor tool on the Claude API and on Claude Platform on AWS, but it can't advise itself. A developer who wants a Haiku advisor for that executor has a single choice, Claude Haiku 5.5 (`claude-haiku-5-5`).